**With a BAA plus Legacy ZDR, which actions on our current org are off limits during an EFS rollout?**

Three, and they share one goal: keeping the no-PHI record off that organization. The record is Anthropic's note that you confirmed an organization processes no protected health information (PHI). A company with both a Business Associate Agreement (BAA) and Legacy Zero Data Retention (ZDR) might already hold PHI in its current organization, so:

- Don't answer **No** to that organization's PHI question.
- Don't link it from another organization.
- Don't request the record for it.

Enterprise Frontier Safeguards (EFS), in beta on Claude Platform, goes in a new organization instead. Talk to your Anthropic account team about that organization before accepting the terms. Only Anthropic support can remove a no-PHI record once it exists.